**Who makes the call when a shared page fetches live data**

Credentials stay out of reach of a page that a colleague built in Claude Code, even while it shows current data from your connected tools. The party that places each request is claude.ai, acting for the page, so neither the viewer's nor the publisher's credentials are visible to it. This is how MCP connector calls work in Claude Code artifacts, the interactive pages published from a session. The feature covers Pro, Max, Ultra, Team, and Enterprise plans and was not available before Claude Code v2.1.209.